To get as many as 300k tokens of output, a developer needs the right API, a supported model and a beta header. The API is the Message Batches API. The model is one of Claude Haiku 5.5, Sonnet 4.6, Sonnet 5, Sonnet 5.5, Opus 4.6, Opus 4.7, Opus 4.8, Opus 5 or Opus 5.5, a list that does not include Claude Mythos 5. The beta header is `output-300k-2026-03-24`.